**Q: I'm writing my first slash command for Claude Code. How do I show people what they're supposed to type after the command name?**

Add an `argument-hint` field to the YAML frontmatter, the configuration block at the top of the command's Markdown file. The command-development skill in Anthropic's plugin-dev plugin (repository anthropics/claude-plugins-official) describes it as a string that documents the command's expected arguments for autocomplete. It has no default, so you have to write it yourself. A command that takes three values would declare:

```yaml
---
argument-hint: [pr-number] [priority] [assignee]
---
```

The skill gives three benefits: users understand which arguments the command takes, the command becomes easier to discover, and its interface is documented.